An engineer at a freight company is writing a Python service that summarizes shipment notes with Claude. His manager said only "we go through Amazon", and he sees two install options that both look right.

The Anthropic Python SDK has two separate AWS integrations, each delivered as its own pip extra, which is an optional add-on named in square brackets after the package name. The one to pick depends on which platform the company uses:

```bash
# Amazon Bedrock
pip install "anthropic[bedrock]"

# Claude Platform on AWS
pip install "anthropic[aws]"
```

The `aws` extra is specifically for Claude Platform on AWS, while Amazon Bedrock support comes from the `bedrock` extra. The engineer confirms which of the two platforms his company uses and runs the matching command.